A home baker approved a flour order through Claude Duet yesterday. Today he wants cake tins from a different shop and assumes the assistant can reuse whatever card it paid with before.

That card won't work again. Each purchase that Claude Duet makes with Link, Stripe's digital wallet, uses a one-time card. The card is scoped to the merchant and the amount, and it works only for that purchase. The cake tins are a new purchase, so he asks Claude Duet for them, Claude Duet finds them and asks for his approval, and he approves the Spend Request (Link's request for permission to pay) in the Link mobile app or at app.link.com. Claude Duet then pays with a one-time card for that shop and amount.

Link is available only in Claude Duet, a research preview for Pro and Max plans in the US, and it needs a US payment method.